# Briefing for developers new to the Zoom REST API

**Scope.** The Zoom REST API has 600+ endpoints for managing meetings, users, webinars, recordings, reports and all Zoom platform resources programmatically. That figure comes from `build-zoom-rest-api-app`, a skill in the partner-built Zoom plugin of Anthropic's knowledge-work-plugins repository.

**Before opening it.** The skill is background reference for deterministic server-side Zoom automation and resource management. It asks that `plan-zoom-product`, `plan-zoom-integration` or `debug-zoom` be preferred first, with this skill consulted later when endpoint-level detail is needed.

**What to read, in order.** The skill lays out five documents for newcomers.

1. API Architecture explains base URLs, regional URLs, the `me` keyword, ID versus UUID, and time formats.
2. Authentication Flows covers OAuth setup for Server-to-Server (S2S), User, PKCE and Device Code.
3. Meeting URLs vs Meeting SDK is about not mixing `join_url` with the Meeting SDK.
4. Meeting Lifecycle walks through Create → Update → Start → End → Delete with webhooks.
5. Rate Limiting Strategy addresses plan tiers, per-user limits and retry patterns.

**What to look up as needed.** Apart from the reading path, the skill links material by subject. Meetings covers CRUD (create, read, update, delete) operations, meeting types and settings. Users covers provisioning and management, and Recordings covers access to cloud recordings and their download. AI Services holds the endpoint inventory for Scribe, which handles file and archive transcription. GraphQL Queries describes an alternative query API, which the skill marks as beta.